Every reader of anthropics/claude-quickstarts creates their own agent and environment when running `ant apply`, and for that reason the repository ignores the lockfile that holds the resulting IDs. A project of your own is treated the opposite way, as the README in `managed-agents/self-hosted-sandboxes/webhook-demo/` advises committing the lockfile there. The file in both cases is `claude-lock.json`.